Producing a document that looks right asks more of a model than orchestrating over Box content, which is a well-bounded job, according to Anthropic's case study on Box. For that reason the company reverses the usual arrangement of a larger planner and a smaller executor. Context gathering typically goes to Claude Sonnet, and the more capable Claude Opus often generates the file (versions are not specified). This reversed routing runs inside the Box Agent.